Anthropic CLI 2.14.0, the `ant` release dated 2026-11-24, added three API features. Two of them were Google-managed data controls, one for Google Cloud projects and one for user profiles. The third was support for compliance review, covering cases, notices and items.